**Stage 1 of the canva-creator example: the posting calendar**

Stage 1 of the canva-creator skill's worked example, in Anthropic's small-business plugin, shows Claude presenting a posting calendar for the owner to approve. The table has five columns: Date, Channel, Theme, Asset type and Caption angle. The boutique owner approves it with one request: "move Jun 11 to Jun 12, I'm posting about the sale that day. Otherwise great." The calendar is updated with that change before the work proceeds to Stage 2, Canva asset generation.